Price checks in a retail monitoring product sometimes start late, and now and then the whole thread seems frozen. The developer suspects a bug in the agent's scripts.

The product runs on Claude Managed Agents (beta) with async tools, where scripts started by the agent make the tool calls and the server schedules them. The server can delay a call while other calls run or wait on the developer. It can also delay one while the agent responds, lists the thread's scripts, or ends one of them. When the agent has a lot of unread output, the server can pause scripts.

A rate limit can explain the freeze. At a rate limit on the organization's sessions, the server retries the script's call later, and the thread does nothing else until then.